**How to control whether Claude Code waits for a forked skill**

A forked skill is one whose frontmatter sets `context: fork`, so that a subagent executes it in isolation. That subagent may run in the background, delivering its result to your conversation when it finishes while you carry on.

**1. Know the default where you invoke it.** An interactive terminal session backgrounds the subagent by default. The VS Code extension's chat panel and the Desktop app may background it or run it in the invoking turn.

**2. Require waiting when you need it.** Add one field:

```yaml
---
name: build-report
description: Produce a build report
context: fork
background: false
---
```

**3. Recognize cases that wait without the field.** These include:

- runs using the `-p` flag or the Agent SDK
- `CLAUDE_CODE_DISABLE_BACKGROUND_TASKS` set to `1`, which switches off other background task features too
- invoking the skill while a previous invocation of it is still running
- a session-scoped scheduled task firing with the skill as its prompt

An agent inside a dynamic workflow also waits for a forked skill it invokes and gets the result itself, with or without `background: false`. Before v2.1.295, that agent didn't wait for a backgrounded skill, and the result landed in the main conversation.

**4. Check the tools your steps use.** Background subagents have a narrower tool set, and a backgrounded forked skill is subject to it. Subagents that fork the conversation are exempt, but a skill's subagent is a regular agent type and isn't. When a step needs a tool outside the narrower set, `background: false` preserves the full set.